**Does a big eval-driven latency search on the Claude API need its own report format, or do I reuse the normal one?**

Reuse it. The report from a measured latency search, in which many changes are weighed against each other on an eval, follows the same hand-back skeleton as a standard latency-optimization report, with two parts filled in a particular way.

Under the results, include a plot or a table of every configuration. A configuration is one combination of model, effort and thinking. For the part on what was tried, use the options table, which has one row per lever looked at, with its status, result and note.

Beyond that skeleton, the search report adds two sections: "the rules written beforehand" and "combinations by configurations".